**I updated `hooks` through `applyFlagSettings()` while Claude was in the middle of working, and the old behavior carried on. When do these changes kick in?**

For `hooks`, on the next turn. The TypeScript Agent SDK's `Query` method `applyFlagSettings()` changes settings on a running session in streaming input mode, and each key has its own timing. These keys apply on the next turn:

* `ultracode`
* `permissions` rules
* `permissions.additionalDirectories`
* `hooks`
* `skillOverrides`
* `agent`

`fastMode` is slightly different: it applies by the next turn, and it can apply sooner when you turn it off. If you tighten `permissions` rules mid-turn, plan for the new rules to start on the following turn.